**Questions and Answers: Finding the Right Household in `/pre-meeting`**

The `/pre-meeting` skill in Anthropic's Claude for Financial Advisors plugin looks a household up differently on a planning platform and on a portfolio analytics platform.

*How is a household found in MoneyGuide?*
The subagent searches by surname, because the skill says MoneyGuide stores households surname first and matches from the start of the name.

*What if the MoneyGuide result is ambiguous or empty?*
Several matches, or a single match that is a different household, produce `IDENTITY MISMATCH` along with what the subagent saw. No match produces `NOTHING FOUND`, with the searched surname named.

*What does Claude check first on an analytics platform such as BlackRock Advisor Center?*
The analytics read a saved portfolio, so Claude is told to list the advisor's saved portfolios and saved households before creating anything. The two kinds are reported separately, and a portfolio whose name contains "Household" is still a portfolio.

*Does an empty list mean the household is unknown?*
It does not. Both lists contain saved objects only, and accounts synced from the custodian never show up in them. An empty result means nothing has been saved for that household.

*Must a saved name match exactly?*
No exact string is required, since advisors choose the names themselves. The skill's example treats "Henderson Family", "Hendersons Q2 60/40" and "Henderson Family — Pre-Meeting 2026-06-24" all as candidates for the Hendersons.

*Can matching holdings justify using a portfolio saved under another name?*
Claude must ask before using it, whatever it holds, because another client on the same model can hold the same funds. At most it becomes a candidate in the question put to the advisor.